EFS coverage, under Anthropic's Enterprise Frontier Safeguards beta for Zero Data Retention, attaches to Messages API requests sent in a workspace configured for EFS, and the model being called doesn't matter. Coverage stops at data that a Claude Platform feature stores for its own use, including when that data comes about inside a Messages API request. Code execution containers, Files API uploads, Batch API results, and Claude Managed Agents sessions are examples of such uncovered data.